A code-review bot has run on Claude Opus 4.8 for months. Its maintainer assumes a newer Opus would cost more and has put off comparing the two.

Claude Opus 5.6, the current Opus model, is the cheaper one: $4 input and $20 output per million tokens, against $5 and $25 for the legacy Claude Opus 4.8. Its reliable knowledge cutoff, the date through which knowledge is most extensive and reliable, is October 2026 rather than January 2026. Both models offer a 1M-token context window and 128K max output on the synchronous Messages API.

Thinking settings deserve a check when switching. Adaptive thinking lets the model decide how much to think, steered by the effort parameter, and on Claude Opus 5.6 it is always on. The Claude API default effort is `medium` for Claude Opus 5.6 and `high` for Claude Opus 4.8, so a bot that never sets effort changes level.